Each test session at Ines's company should record Claude's final answer to a file, and she is unsure where the two pieces of setup belong so that every session picks them up.

For a Claude Code self-hosted environment (public beta on Team and Enterprise plans), the capture hook goes in `~/.claude/` on the runner host, because the runner seeds that directory into every session. The capture hook is a Stop hook that saves each turn's final reply, and it has two parts:

* The settings block that registers the hook is merged into `~/.claude/settings.json`.
* The script is saved as `~/.claude/hooks/e2e-stop-hook-capture.sh` and made executable.

Ines does this before starting the runner, since the runner snapshots `~/.claude/` once at startup. She installs it only on runners that serve her test environment.